**No attachments on a message: empty list or something else?**

*Terse one. Compliance API, Get chat messages. I typed the attachment fields as non-optional lists. Safe?*

No, make them nullable. Each message in a Claude Enterprise chat lists its files and artifacts in three arrays, named `files`, `generated_files` and `artifacts`, and any of them can be `null`. Anthropic's sample response omits the `null` arrays, so types copied from it look stricter than the real data.

In Python, where `chat` is the parsed JSON response, normalize the value before you iterate:

```python
for message in chat["chat_messages"]:
    for key in ("files", "generated_files", "artifacts"):
        for entry in message.get(key) or []:
            print(key, entry["id"])
```

The `or []` turns a `null` array into an empty loop.